**I assumed Anthropic's Intuit story was about a mid-size fintech startup using the Claude chat app. Is that right?**

No. Anthropic's case study on Intuit classifies it as a large company, with financial services as its industry and North America as its location. The product listed is the Claude Platform. Intuit, the maker of TurboTax, built Claude into its own AI financial assistant, Intuit Assist for TurboTax, reaching the model through Amazon Bedrock, so that TurboTax customers receive explanations of their federal tax calculations inside Intuit's software.